**Lab: feeding a self-hosted sandbox worker from the event stream (Python)**

Goal: serve tool calls from the threads of a dynamic workflow run, a multi-thread job that an agent starts in a Claude Managed Agents session (beta).

**Step 1: pick the stream.** Sandbox tool calls on a self-hosted sandbox, custom tool calls and tool confirmations from run threads all appear on the primary thread's stream, which is the session-level event stream.

**Step 2: pick the trigger.** Route on the tool-use event itself.

```python
import queue

TOOL_EVENTS = {
    "agent.tool_use",
    "agent.mcp_tool_use",
    "agent.custom_tool_use",
}
pending = queue.Queue()

def on_event(event):
    if event.type in TOOL_EVENTS:
        print("call from thread", event.session_thread_id)
        pending.put(event)  # worker handles calls that need the client
```

**Step 3: answer.** The reply carries only the `tool_use_id` or `custom_tool_use_id`. The code reads `session_thread_id` to log which run thread asked, and nothing more.

**Experiment.** Change `on_event` so that it releases calls only after a `session.status_idle` with `requires_action`, then start a run with many threads. A call from one thread sits unanswered while the others work.

**Why it stalls.** A running run keeps the session `running`, even at moments when none of its threads is active. The single exception is a `requires_action` idle, sent only when no thread is working and one waits on the client. Busy sibling threads therefore suppress it.

**Shutting the worker down.** Don't expect `idle` right after `workflow_run.status_ended`. The session usually stays `running` while the agent takes its turn on the run's ending notice. A `requires_action` or `retries_exhausted` idle may come earlier, and the budget or an interrupt can delay the notice.